A plant director has a customer call in an hour and asks whether the suspect count can be trimmed to the parts from a single afternoon. The records do not show which parts were made when.

The `ncr-writeup` skill in Anthropic's Claude for Manufacturing plugin instructs Claude: "Never narrow the scope to make the number look better." It names this as the failure that turns a contained problem into a recall, and says two fields exist to prevent it. In the nonconformance report, `scope_reasoning` explains how the suspect quantity was reached, and `traceability_complete` goes false with a reason when records have gaps. The skill's view is that a widened scope with an honest explanation is a defensible position, while a narrow one built on traceability nobody has is not.